`oid`, `sub`, and `tid` hold identical values in Microsoft Entra v1.0 and v2.0 tokens. In Workload Identity Federation for the Claude API, `oid` and `sub` carry the managed identity's object ID, and `tid` carries the tenant ID. Four things do differ by token version: the issuer URL, the **Token issuer** selection in the Claude Console's **Connect workload** wizard, the audience value, and the name of the client ID claim. The rest of the setup applies unchanged.